The Discounted Cash Flow (DCF) modeling Skill in Claude for Financial Services builds DCF valuation models with WACC (weighted average cost of capital) calculations, scenario toggles, and sensitivity tables. It delivers three outputs: an Excel DCF model with detailed cash flow projections and valuation, a sensitivity analysis showing the impact of key assumptions, and an executive summary with the valuation range and key drivers. Suggested data sources are FactSet/CapIQ/Daloopa for public company fundamentals, FactSet for consensus estimates, and broker research. Like the other Skills in the set, it is in research preview with waitlist access.